**The limits of `org:admin` in the Anthropic Terraform provider**

`org:admin` is the OAuth scope that lets the Anthropic Terraform provider manage organization resources on the Claude API, including service accounts, federation issuers and federation rules. The scope doesn't cover every change. Some changes need the Claude Console even when the provider's credential holds `org:admin`. One example is managing a federation rule that grants the `org:admin` scope.